Two batches of hotel review replies sit frozen. One stopped when the money ran out, and the other stopped after a front-desk manager pressed the app's pause button. The developer's fix is the same for both, a higher spending limit, and only the first batch moves.

In Claude Managed Agents (beta), these batches are dynamic workflow runs, which an agent starts for work with many pieces. The way to resume one depends on what paused it.

For a run that the session budget paused, raise or remove the budget. For a run that your `user.interrupt` paused, send a `user.message` asking the agent to resume, because a budget change can't be counted on to restart it.

The order matters when both causes apply. While the session is `idle` with `budget_reached`, a `user.message` returns 400, so raise or remove the budget first and send the message afterwards.